Cache hit rate affects how much total input fits under a Claude API input tokens per minute (ITPM) limit, because tokens read from the cache are not counted toward that limit. At an 80 percent hit rate, a 2,000,000 ITPM limit can effectively handle 10,000,000 input tokens each minute: 2M uncached and 8M cached. The cached portion is not free. It is billed at the cache read rate, a fraction of the base input price.